**Troubleshooting Kling 3 Pro in QuickDesign: questions and answers**

These answers follow the QuickDesign skill's guidance for Kling 3 Pro (`kling-3-pro`), a video model reached through the `@quickdesign/cli` tool. Comparisons are with Seedance 2.0 R2V, the reference-to-video model.

*Why does the voice change between segments?*
Kling 3 Pro has no `audio_urls` continuity, so each segment is generated with a new voice. The skill says a multi-segment Kling video will be voice-incoherent unless an external pipeline of text-to-speech (TTS) plus lipsync is used.

*Can a prompt refer to an image as `@Image1`?*
No. Kling 3 Pro has no such reference grammar. Descriptive wording therefore counts for more than it does with Seedance R2V, and the skill tells prompt writers to be more verbal.

*What shape should a prompt take?*
The compact skeleton has three parts: a description of the scene, then action or motion verbs, then the aspect ratio.

```
<scene description>. <action / motion verbs OK here, unlike Seedance>.
<aspect ratio> format.
```

As the skeleton itself notes, motion verbs are acceptable for Kling 3 Pro, which is a difference from Seedance.

*Is it necessary to turn off music and subtitles in the prompt?*
The skill describes the subtitle and music defaults of Kling 3 Pro as less aggressive than Seedance's. It recommends adding both of these lines anyway, to be safe:

```
No music score.
No subtitles.
```